**Q: An `input_transformations` entry has `"path": "messages.3.content.0"`. How do I map that to my request?**

Read it as two indexes into the body you sent to `POST /v1/messages`. The `path` field has the form `messages.{i}.content.{j}`, where `i` indexes the `messages` array you sent and `j` indexes that message's `content` array. Your example points to the block at index 0 of the `content` array in the message at index 3.

Messages API error messages use the same form. Both entry types carry `path`: `thinking_dropped` for blocks removed from the prompt and `thinking_mismatch_allowed` for blocks left in place. The array is a beta feature that requires `anthropic-beta: thinking-binding-controls-2026-08-01`.